The card `Your organization's launcher started a different Claude Code version` in Claude Desktop on 3P has details that are useful for the fix: they name the Claude Code version or versions that Claude Desktop accepts. The card shows after a corporate launcher, meaning the organization's program for starting Claude Code, runs an unaccepted version and Claude Desktop stops the process. An administrator can compare the version that the launcher ran with the accepted ones named in those details to see the mismatch that blocked the Code session.